**I have three questions about one contract PDF. Must I upload it to Claude three times from Python?**

Once is enough. Upload it through the Claude Files API, reuse its `file_id` in a `document` block for every Messages API request, and delete it afterwards. The upload is free, but file content used in messages is billed as input tokens. This needs SDK 0.124.0 or later, takes no beta header, and isn't available on Amazon Bedrock or Google Vertex AI.

```python
import anthropic

client = anthropic.Anthropic()

uploaded = client.files.upload(
    file=("contract.pdf", open("contract.pdf", "rb"), "application/pdf"),
)

questions = [
    "What are the key terms and conditions?",
    "What is the termination clause?",
    "Summarize the payment schedule.",
]

for question in questions:
    response = client.messages.create(
        model="claude-opus-5-6",
        max_tokens=16000,
        messages=[{
            "role": "user",
            "content": [
                {"type": "text", "text": question},
                {"type": "document", "source": {"type": "file", "file_id": uploaded.id}}
            ]
        }],
    )
    print(next((b.text for b in response.content if b.type == "text"), ""))

client.files.delete(uploaded.id)
```